**`/model` in Claude Code 2.1.153**

The `/model` command in Claude Code, Anthropic's agentic coding tool, opens a picker for choosing a model. Version 2.1.153 changed it to save the selection as the default for new sessions, which matched the behavior of the IDE. Pressing `s` in the picker switches models for the current session only. Because the `s` action replaced the earlier `d` action, anyone who customized the `modelPicker:setAsDefault` keybinding needs to rename it to `modelPicker:thisSessionOnly` in keybindings.json.